**Key features of the Kotlin LSP plugin**

The Kotlin LSP plugin for Claude Code names these as its key features in its marketplace listing:

- semantic highlighting
- code completion
- on-the-fly diagnostics
- navigation to Kotlin and Java sources
- code actions with quickfixes and inspections
- import organization
- rename refactoring
- documentation hovers

Navigation is not limited to Kotlin code, since Java sources are also reachable.